Renée is wiring a reporting job for a chain of climbing gyms whose office staff work in Claude Enterprise. She holds a working key, but she has been guessing at URLs and field names from a colleague's old script.

She can stop guessing by opening the endpoint reference for the Claude Enterprise Analytics API, published in the API docs under the path `api/beta/organization/analytics`:

https://platform.claude.com/docs/en/api/beta/organization/analytics

That reference documents the endpoints that return engagement, adoption, and cost data. Requests need an Analytics API key, which is an Enterprise Admin API key with the `read:analytics` scope, created in claude.ai by the primary owner. A Console Admin API key (`sk-ant-admin01-...`) cannot call this API. Renée should send the `anthropic-version` header on every request and pace her job, since the default limit is 60 requests per minute for the whole organization across all of this API's endpoints.